While tidying his laptop, a data analyst named Kwame dropped a plugin catalog he thought he no longer used. The next morning a plugin he relies on for reports was gone, and he wondered what else had vanished and how to get it back.

The output of the Claude Code command he ran holds the answer. Running

```bash
claude plugin marketplace remove your-marketplace
```

prints `Successfully removed marketplace: your-marketplace`. In a terminal, success lines leave out `Successfully`. When the command uninstalls plugins, it lists them under a line such as `Also uninstalled 2 plugins from this marketplace:`.

To use one of them again, Kwame adds the marketplace back with `claude plugin marketplace add` and then reinstalls the plugin. He should expect to set it up afresh, since removal from the last declaring scope also deletes saved options, secrets and data where Claude Code can.